From a terminal, you can send work to a cloud virtual machine instead of running it on your own computer by adding one flag:

```bash
claude --cloud
```

Opening claude.ai/code in a browser, using the Claude mobile app, or selecting **Cloud** in the Desktop app leads to the same kind of session. The places to carry on the conversation are claude.ai, the mobile app, and the Desktop app. Each of these routes starts a Claude Code cloud session.